# Choosing an AI Companion Helper in the Zoom Meeting SDK for Windows

`IMeetingAICompanionController` is the Zoom Meeting SDK for Windows interface that hands out helpers for AI-powered meeting features. It offers three, and the choice depends on what the app should do.

**If the app needs a summary of the meeting,** use `IMeetingAICompanionSmartSummaryHelper`, returned by `GetMeetingAICompanionSmartSummaryHelper()`. This current helper gives access to Smart Summary, whose AI-generated summaries record key points, action items and decisions. Events reach the app through a subclass of `IMeetingAICompanionSmartSummaryHelperEvent`, registered with `summaryHelper->SetEvent(&summaryHandler)`, where `summaryHelper` is the helper and `summaryHandler` is an instance of the subclass.

**If users should be able to ask about the meeting,** use `IMeetingAICompanionQueryHelper`. It backs AI Query, in which people pose questions about meeting content and get AI-generated answers. With the controller held in `aiCtrl`, the call is `aiCtrl->GetMeetingAICompanionQueryHelper()`. This helper is current as well.

**If code calls `GetMeetingSmartSummaryHelper()`,** it is using `IMeetingSmartSummaryHelper`, the legacy smart summary API. That helper is deprecated. Its name differs from the current one only by the missing `AICompanion`.

Whichever current helper is chosen, AI Companion features carry the same requirements:

1. The feature is enabled in Zoom account settings.
2. The user has host privileges, which are needed for starting features.
3. A meeting is in progress, shown by the status `MEETING_STATUS_INMEETING`.